**Question:** I'm just the developer on this project, and I need someone to issue me an admin key for our Claude Enterprise organization. Whom should I ask?

**Answer:** Ask either a primary owner or an organization owner, since those are the two roles that can create an Enterprise Admin API key in a Claude Enterprise organization. The scopes that your program needs decide which of them can help.

A primary owner can select any scope. An organization owner is limited in two ways: they can select only Compliance API scopes, and only on a key for their own organization. If your program needs anything else, such as `read:analytics` or `read:members`, go to the primary owner. Bring the complete list of scopes, because none can be added after the key exists.